# Review: a team runbook entry for expired AWS credentials in Claude Code

A teammate submitted this draft for developers who use Claude Code with Claude Platform on AWS:

```text
If the error contains "run `aws sso login --profile myprofile` in another terminal":
1. Quit Claude Code.
2. Run aws sso login --profile myprofile.
3. Start Claude Code again.
```

**Comment 1: match on the opening words.** The draft identifies the error by its action hint, the middle part of the message, and that text varies with each person's setup. The stable part is the leading `AWS credentials expired or invalid`. The same rule holds for `AWS authentication failed` and `Google Cloud credentials expired or invalid`.

**Comment 2: don't hard-code the command.** `aws sso login --profile myprofile` is an example. When `awsAuthRefresh` (the configured refresh command) is set, the reader should run whichever command the message names in another terminal, complete the browser sign-in, and retry.

**Comment 3: the restart is unnecessary.** In an interactive session with `awsAuthRefresh` set, `/login` can run that same command while Claude Code stays open. Choose **3rd-party platform**, then pick **Claude Platform on AWS · refresh credentials** under **Using 3rd-party platforms**.

**Comment 4: cover people without `awsAuthRefresh`.** They need to refresh their own AWS credential, which may be an SSO sign-in, access keys, an API key, or a proxy token.

**Comment 5: add the exception.** If the hint says credentials are managed by this environment, the app that launched Claude Code owns the credential, and the reader should retry or contact an administrator.